**Q: Which Claude Code release brought in Sonnet 5.5, and what does that model cost?**

Claude Code 2.1.284 added Claude Sonnet 5.5, whose model ID is `claude-sonnet-5-5`, and made it the default Sonnet model on the Anthropic API. The release notes list it with 1M context and pricing of $2/$10 per Mtok (million tokens), with cache reads at $0.20/Mtok. That cache-read figure belongs to Claude Sonnet 5.5 specifically, because the price of a cache read differs by model. The default later moved on: Claude Code 2.1.354 added Claude Sonnet 5.6 (`claude-sonnet-5-6`) as the default Sonnet model on most plans and providers.